Support tickets at a language school share one complaint: a student asks for the automatic recap to begin, it never does, and the Windows app shows only "failed". The support lead asks whether the app can say if someone refused or the request simply expired.

It can. The Zoom Meeting SDK for Windows reports a failed start of Smart Summary, Zoom's AI-generated meeting summary feature, through `onFailedToStartSmartSummary(bool bTimeout)`. The boolean separates the two cases. When `bTimeout` is true, the request timed out. When it is false, the host or cohost declined the request. The Zoom plugin in Anthropic's knowledge-work-plugins repository gives this outline:

```cpp
void onFailedToStartSmartSummary(bool bTimeout) override {
    if (bTimeout) {
        // Request timed out
    } else {
        // Host/cohost declined the request
    }
}
```

The school's developers can put a different message in each branch, one for the timeout and one for the refusal.